Suppose a QA test on a Claude for Legal skill comes out correct, but only because one of the plugin's shared `CLAUDE.md` guardrails stepped in. The contributor's job is then to write that behavior into the skill's own instruction file, `SKILL.md`, so the skill holds the necessary knowledge by itself. The guardrail is kept too, as "belt and suspenders." `CONTRIBUTING.md` in anthropics/claude-for-legal offers this as its rule of thumb.